**Where the anchoring phenomenon is stored**

Students in every tier of a differentiated science lesson work with the same phenomenon, known as the anchoring phenomenon. When Anthropic's `k12-lesson-differentiation` skill (from the anthropics/k12-teacher-skills repository) writes `differentiation.json` for a science lesson, the phenomenon goes into this field:

```
shared.anchor_task
```

The name resembles `anchor_activity`, the key that the worksheet template uses for its "If you finish early" section, but under the science mapping `anchor_task` is the key that carries the phenomenon.